**Own Entra app without editing the manifest file**

Hand-editing the manifest is not how every organization points Claude for Outlook at its own Entra app. When two conditions hold, namely that the add-in is deployed through a third-party platform and that its manifests are generated rather than downloaded and edited, the client ID goes into the tool that generates them. That tool is the setup wizard, and the value it takes for the Entra app's client ID is named `graph_client_id`.